**Does Anthropic's consumer explanation of personal data in training cover me if I only use Claude Code?**

*I pay for Claude Max but almost never open the chat app. I'm in Claude Code all day. Am I a "consumer" for the purposes of how my data relates to model training?*

Yes. Anthropic's Privacy Center explanation of how personal data is used in model training applies to its consumer products, such as Claude Free, Pro and Max, and it also applies when accounts on those plans use Claude Code. Since your Claude Code sessions run through a Max account, the consumer terms describe your situation. Commercial products are treated separately: Claude for Work and the Anthropic API have their own article, so someone using those should read that one instead.